**A conversation about the two unscheduled axt-verify commands**

Two engineers discuss `axt-verify`, the verifier Anthropic publishes for Claude Platform's Access Transparency transparency log, which is in beta.

**Mara:** I only want to test the checkpoint, the signed statement committing to the log's entries. Must I page through the Activity Feed?

**Tomas:** No. `axt-verify checkpoint` stops after the checkpoint and append-only steps.

**Mara:** Which checkpoint problems count as failures?

**Tomas:** The tool exits with status `1` if the origin line is wrong, if any key built into the release lacks a valid signature, or if the signed note is malformed, say a root hash that is not 32 bytes. It does the same when the log shrank or cannot prove it extends the saved checkpoint, and then it prints both checkpoints and the proof. Two signed checkpoints sharing a tree size with different root hashes also fail.

**Mara:** I also have last month's export. Will checking it disturb the scheduled job's state?

**Tomas:** It will not. `axt-verify events FILE` leaves the state file alone and does not read the feed. It proves that each event in the file is still committed under the current checkpoint.

**Mara:** I tried it on this morning's export and got status `3`.

**Tomas:** Then an event's index was beyond the latest published checkpoint. The command waited up to a minute for a covering checkpoint, saw none, and reported the event as not yet covered. Run it again later.

**Mara:** And if nothing changes?

**Tomas:** If the same event is uncovered on two runs a day or more apart, it is a verification failure, escalated as for status `1`.